**Design note: how expressive an MCP `inputSchema` can be**

In the Model Context Protocol (MCP) 2026-07-28 schema, a `Tool` describes its parameters in `inputSchema`. This note records what a server author may put there beyond the required root `"type": "object"`.

**Dialect.** When `$schema` is absent, the schema is interpreted as JSON Schema 2020-12. The tool's optional `outputSchema` shares that default. An author who needs draft-07 for the input states it with `"$schema": "http://json-schema.org/draft-07/schema#"`.

**Vocabulary.** MCP does not restrict authors to a subset of 2020-12. Reusable pieces can be written with the reference keywords `$ref`, `$defs` and `$anchor`. Rules that depend on other values can use `if`/`then`/`else`. Alternatives and combinations can use `oneOf`, `anyOf`, `allOf` and `not`. All remaining standard validation and annotation keywords are available as well.

**A constraint on composition.** With composition keywords, property definitions belong at the root, and each branch should assert only presence, for instance through `required`. The reason lies in how branches fail: a subschema rejected for a wrong type looks the same as one that was never applicable. A type constraint written inside a `oneOf` branch therefore goes unenforced whenever that branch is the one that does not match.

**Mirroring an argument into a header.** A property schema may carry the `x-mcp-header` annotation. On the Streamable HTTP transport, it causes the value of that argument to be mirrored into an HTTP header. The annotation sits on an individual property's schema, and the Streamable HTTP transport specification sets the rules for when it is valid and how the value is extracted, so those rules govern any use of it.